An empty result from `files.list` just after a Claude Managed Agents (beta) turn ends does not necessarily mean that the agent wrote no output files. The Files API needs a short time, roughly 1 to 3 seconds, to index them. One or two further attempts are the recommended response, because this lag follows the `session.status_idle` event.